Month after month, a retail chain's controller signs reconciliations in which no single item looks alarming, yet she suspects the pile of open differences is getting larger. The reconciliation skill in Anthropic's finance plugin recommends tracking reconciling item totals over time so that growing balances become visible. It names four checks. Compare the total of outstanding items with the prior period. Raise a flag if that total exceeds the materiality threshold. Raise a flag if the number of items grows period over period. Identify items that show up every period, because such recurrence may indicate a process issue. Applying these to her monthly files would show whether the backlog is growing in amount, in count or through repeats. The skill is not financial advice, and qualified financial professionals should review the work before sign-off.